To look back at recent work, a user can ask Claude "what did I work on this week". To begin tracking, the request might be "start a timer for the Acme redesign", and for billing it might be "invoice the tracked time on the rebrand project". The project names are only samples. All three requests come from the marketplace listing of the Harvest plugin for Claude.